`integration-test.sh` illustrates the integration tests that plugin-dev's hook-development advanced reference recommends for exercising the full Claude Code hook workflow. It exports `CLAUDE_PROJECT_DIR` as a temporary test directory and `CLAUDE_PLUGIN_ROOT` as the current directory, pipes `{}` into a SessionStart hook script, checks that an expected file exists, and removes the test directory at the end.

```bash
# integration-test.sh
#!/bin/bash

# Set up test environment
export CLAUDE_PROJECT_DIR="/tmp/test-project"
export CLAUDE_PLUGIN_ROOT="$(pwd)"
mkdir -p "$CLAUDE_PROJECT_DIR"

# Test SessionStart hook
echo '{}' | bash hooks/session-start.sh
if [ -f "/tmp/session-initialized" ]; then
  echo "✓ SessionStart hook works"
else
  echo "✗ SessionStart hook failed"
fi

# Clean up
rm -rf "$CLAUDE_PROJECT_DIR"
```